# What an MCP tunnel on Claude Platform is

An MCP tunnel on Claude Platform links a workspace to Model Context Protocol (MCP) servers that run privately in your own network. Once the link exists, Claude Managed Agents and the Messages API can call those servers. The feature is a research preview on the Claude API.

The software you deploy is called the tunnel stack, and it has two components. Both run inside your network.

The first is **cloudflared**, Cloudflare's open-source tunnel connector. It opens connections to the tunnel edge in the outbound direction only, and over those connections it carries encrypted traffic from Anthropic to the second component.

The second is the **proxy**, Anthropic's routing component, which has three jobs. It terminates inner TLS, the encryption layer that runs from Anthropic's back end to your proxy. It checks that upstream IP addresses fall within an allowed range. It then sends each request to the right upstream MCP server, meaning one of your private servers behind the proxy, and it picks the server by hostname.

Hostname routing is possible because every MCP server you expose receives its own hostname under your tunnel domain. A documentation server, for instance, could be reached at `docs.<your-tunnel-domain>`. There are two ways to put such a hostname to use. You can attach it to an agent in the Claude Console, or you can pass it to the Messages API through the MCP connector.

Following one request from end to end shows the division of labor: the request names a tunnel hostname, cloudflared carries it in encrypted form to the proxy, and the proxy decrypts it, validates the upstream IP, and routes it to the server that the hostname identifies.